The profile icon in the Google Play Store app is the first thing to tap during a manual update of Claude for Android. It sits at the top right of the screen. Opening the Play Store app is step one of the update, tapping this icon is step two, and from there the user continues to "Manage apps & device."